**Q: I've been avoiding tool search because I assume it makes a Claude agent painfully slow. Am I wrong to worry?**

The slowdown is real but small. Tool search on Claude Platform keeps tool definitions marked `defer_loading: true` out of the context window until Claude asks for them, so Claude spends one extra turn looking up a tool. That extra turn is the latency cost.

In exchange you get a large reduction in baseline context usage, the space that tool definitions would otherwise occupy before any work begins. The trade suits agents with 10 or more tools where most aren't needed on every turn, because those unused schemas no longer sit in context upfront.